**Startup checks can overlook policy-granted cluster DNS**

The startup checks of self-hosted Claude Managed Agents on Kubernetes keep a sandbox pod from starting when it can connect to an address that should be blocked. They can miss one kind of access: cluster DNS opened by a network policy, such as a policy that gives DNS to all pods. The release archive's documentation includes separate DNS checks. Run those at install time and again each time your network policies change.